Compare two TypeScript calls that use Claude's structured outputs (JSON responses shaped by a schema) through `parse()` and `jsonSchemaOutputFormat()`. The first imports its schema or builds it in code at runtime, and its result is typed `unknown`. The second writes the schema inline and adds `as const`, so the compiler infers a type such as `{ name: string; email: string } | null`. In both cases the Claude TypeScript SDK puts the result on the same property, `parsed_output`.

```typescript
console.log(response.parsed_output);
```